Tool output comes from the developer's server, yet in a conversation with Claude on Amazon Bedrock it is sent under the user role. All of the tool result parts are placed together in a single user message that follows Claude's tool request. In the Claude Academy Bedrock example, the printed history ends with such a message holding "2025-04-03 12:54:00" and status "success". The course's Python code builds it by passing the results of its `run_tools()` helper to `add_user_message()`:

```python
add_user_message(messages, run_tools(parts))
```